A support engineer at a logistics company gets a ticket saying that one thread inside a session went somewhere unexpected. She has two identifiers copied into the ticket, one for the session and one for the thread, and she wants to read through what happened in that thread.

The Claude API's beta sessions reference covers this with the List Session Thread Events endpoint, which lists the events of one session thread. It is a GET request, and the thread is addressed through its parent session, so both identifiers go into the path:

```
GET /v1/sessions/{session_id}/threads/{thread_id}/events
```

She replaces `{session_id}` with the session's ID and `{thread_id}` with the thread's ID. The final segment is `events`. The endpoint belongs to the beta part of the Claude API reference.